**Q: To look up an Anthropic organization webhook in Terraform, is the endpoint's ID all I have to supply?**

Yes. The `anthropic_beta_organization_webhook` data source in the Anthropic Terraform provider has one required argument, `webhook_endpoint_id`, a String holding the ID of the webhook endpoint:

```hcl
data "anthropic_beta_organization_webhook" "example" {
  webhook_endpoint_id = var.webhook_endpoint_id
}
```

Here `var.webhook_endpoint_id` is a variable you define with your endpoint's ID. The one optional argument is `betas`, which adds values to the `anthropic-beta` header. Everything else in the schema, such as `url`, `state` and `enabled_events`, is read-only. The lookup also needs an organization-level credential, since the endpoint belongs to the organization rather than to one of its workspaces.